To tidy up a courier app's infrastructure code, an engineer defines one constant for "the Claude service name" and plans to reuse it in request signing, URLs, network setup and key policies.

One constant won't do. Claude Platform on AWS uses four look-alike identifiers, each a distinct string:

| Used for | String |
| --- | --- |
| SigV4 service name, when signing requests | `aws-external-anthropic` |
| Base URL hostname, also the private DNS name | `aws-external-anthropic.{region}.api.aws` |
| AWS PrivateLink endpoint service name | `com.amazonaws.{region}.aws-external-anthropic` |
| Service principal in a key policy for customer-managed encryption keys (CMEK) | `aws-external-anthropic.amazonaws.com` |

Two of the four contain a region and two don't. A wrong SigV4 service name produces only a generic signature-rejection error, and a CMEK key policy problem surfaces only when the key is attached to a workspace.